Auto mode is the Claude Code permission mode to choose when you want Claude to work unattended with `/ship` or `/steward`. Manual mode and `acceptEdits` mode behave differently: Claude waits at each prompt. A watch, the ongoing work in which Claude checks the pull request and pushes fixes, doesn't start at all in plan mode, in `bypassPermissions` mode, or in a background session.